# The secrets file of the self-hosted Agent Proxy

The secrets file is a YAML document on the machine where the self-hosted Agent Proxy runs. It maps ids to secrets, so that a credential on claude.ai can contain `secret:<id>` rather than a value. The proxy finds it through the environment variable `SELF_HOSTED_AGENT_PROXY_SECRETS_FILE`. On a VM, a systemd drop-in can set it:

```ini
[Service]
Environment=SELF_HOSTED_AGENT_PROXY_SECRETS_FILE=/etc/agent-proxy/secrets.yaml
```

Ownership on a VM is `root:agent-proxy` and the mode is 640. The proxy's account can then read its entries but has no way to rewrite them.

Every entry must have `allowed_hosts`, and that list, rather than the hosts on the credential, governs where the secret may go. Items come in two shapes. One is an exact host containing at least one dot, like `api.example.com`. The other is `*.` followed by a domain you control with two or more labels. A lone `*` is refused, as are wildcards over some shared domains. Domains open to public name registration are no place for a wildcard.

Changing the file differs from changing a value. Adding or fixing an entry means installing the new file on a VM, or replacing the ConfigMap in Kubernetes, and then restarting the proxy. The Kubernetes restart is `kubectl rollout restart` on the proxy's Deployment, followed by a wait for the rollout. A file that doesn't parse keeps the proxy from starting, so check that `/readyz` answers 200 afterward.

How a new value arrives depends on the entry's `material`, the field naming its source. A `file:` value takes effect with no restart, although a pod's mounted file may lag by more than a minute. An `env:` value requires a restart, and a value in a cloud secret manager calls for a 5-minute wait.